Google Cloud reads just one `anthropic-beta` header on a Claude request and ignores any others. Repeating the header once per beta feature therefore loses names on that platform. When several betas are sent by header, they belong together in one header value with commas between them. Amazon Bedrock's InvokeModel API is separate: it reads names from the body's `anthropic_beta` array.

```http
anthropic-beta: thinking-binding-controls-2026-08-01,compact-2026-09-04
```